**Odd one: `acme/docs` sits under `read_only_repositories` in our Bundle, yet Claude wrote to it from a Slack channel. How can that happen?**

Look at the other Claude Tag Bundles that apply in that channel. A Bundle's read-only list doesn't override write access from elsewhere: Claude can still write to a read-only repository in any channel where another Bundle grants write access.

With the Claude Tag API (beta, Claude Enterprise organizations only), retrieve each of those Bundles' repositories and check `repositories`, the write access list. The grant could be the name `acme/docs` itself, or an `owner/*` entry such as `acme/*`, which covers every repository that Claude's GitHub App reaches in that GitHub organization.